**VS Code refuses to start Claude Code in a PowerShell terminal**

On Windows, opening Claude Code in VS Code's integrated terminal with PowerShell as the shell makes the extension look for the installed `claude` executable on PATH. When the search comes up empty, the extension declines to launch anything, and it keeps declining until `claude` can be found on PATH. The message suggests installing the CLI or adding it to the system PATH and then restarting the editor, and it begins `Could not locate the Claude CLI on PATH`.